A warehouse-inventory agent's job has been asked to end, and the admin tool wants the record closed at once without waiting for the server to answer. The developer also hopes this will cut short a slow tool that is still running.

Self-hosted Claude Managed Agents (beta) covers the first wish only. Passing `force: true` to `POST /v1/environments/{environment_id}/work/{work_id}/stop` marks the work item `stopped` immediately, skipping the wait for confirmation from the worker, the process handling the session. The CLI flag is `--force`, and the Python SDK takes `force=True`:

```python
import os

import anthropic

client = anthropic.Anthropic()

work = client.beta.environments.work.stop(
    os.environ["ANTHROPIC_WORK_ID"],
    environment_id=os.environ["ANTHROPIC_ENVIRONMENT_ID"],
    force=True,
)
```

An in-flight tool call ends no sooner with a forced stop, because the worker still detects the stop on its next heartbeat.